**Few-shot learning and format imitation in a sublease summary**

Few-shot learning, which means supplying a handful of examples in the prompt, shaped the layout of the result in the multi-shot example of the Claude Cookbook guide "Summarization with Claude" (August 2024). The code, which calls `claude-sonnet-5-5`, included three sample summaries and never explicitly told Claude to follow their format. The summary of a new sublease agreement still came back in that same format, with sections tagged `<parties involved>`, `<property details>`, `<term and rent>`, `<responsibilities>` and `<special provisions>`. The guide presents this as an illustration of Claude generalizing from a few examples to new inputs.